# How to run most Bash commands without prompts in Claude Code while blocking a few

Suppose you want Claude Code to run shell commands without asking you each time, apart from a short list that should be rejected. The approach combines one allow rule with one hook. A hook is a custom shell command that you register to evaluate permissions at runtime, and a PreToolUse hook runs ahead of the permission prompt, where it can deny a call, force a prompt, or skip the prompt.

**Step 1: allow the whole Bash tool.** Put `"Bash"` in the allow list of your settings:

```json
{
  "permissions": {
    "allow": ["Bash"]
  }
}
```

**Step 2: register a PreToolUse hook that rejects the specific commands.** Have it exit with code 2 when it sees one of them.

**Why the block wins.** Exit code 2 halts the tool call before permission rules are evaluated. The `"Bash"` allow rule would otherwise approve the command, but the block takes precedence over it.

**Limits**

- `EndConversation` calls skip PreToolUse hooks, so no hook of this type sees them.
- An installed mod that handles the `tool.check` event answers after your hook has run. In a setup with no managed settings, no `managed-mcp.json` file, and no Team or Enterprise `/login` as the session's credential, such a mod can approve a call that your hook blocked. With any one of those three present, the built-in guard loads by default, and your block then holds by default against approval from a mod that isn't your organization's.